**How to build and publish a form with the Ninout connector for Claude**

The Ninout connector lets you work out a form in dialogue with Claude and then publish it on Ninout, the platform behind Ask One, CREATIVE SURVEY, and Fan Fan Fan. The steps below describe one reasonable order of work.

1. Describe the purpose of the form. The connector supports creating and publishing forms for a wide range of use cases, from surveys to inquiry forms.
2. Shape the design interactively. In the chat you can settle the form's structure, its questions, the choices offered for each question, and its branching logic.
3. Let Claude create the pieces. The connector exposes tools for adding form elements, including `create_survey`, `create_question`, `add_answer_item`, `create_sub_item`, and `create_logic`. It also offers `create_collector`, `create_complete_action`, `create_variable`, and `create_questionnaire_variable`.
4. Add any extras the form needs. Through Claude you can configure AI-assisted input support, external data lookups, webhook notifications, and integrations with external services. Among the creation tools are `create_ai_lookup`, `create_lookup`, and `create_service_integration`.
5. Publish the form, which also happens through the conversation.

For example, a team wanting an inquiry form could ask Claude to draft the questions and answer choices, add branching so that different inquiry types lead down different paths, set up a webhook notification, and then publish it.